**A consultant told us anything short of 90 percent "solved in one touch" means our Claude ticket routing is failing. True?**

That bar is well above the usual benchmarks. What the consultant describes is first-contact resolution rate: the percentage of tickets resolved during the first interaction with the customer. Industry benchmarks typically run from 70 to 75 percent, and top performers reach 80 percent or higher. A team at 78 percent, for instance, is above the typical range and close to top-performer territory. Keep in mind that a high rate points to two things together, efficient routing and well-prepared support teams, so the number reflects your agents' readiness as well as the Claude router.